**How Anthropic's Data Processing Addendum Is Accepted**

Anthropic's Data Processing Addendum, usually shortened to DPA, does not stand apart from the contract that a commercial customer accepts. It is automatically incorporated into Anthropic's Commercial Terms of Service. Those terms cover Anthropic's commercial products, of which Claude for Work and the Claude API are two examples.

The DPA comes with Standard Contractual Clauses, abbreviated SCCs. The incorporation covers both: it is the DPA with its SCCs that becomes part of the Commercial Terms of Service, and this happens automatically.

Acceptance follows from that structure. When a customer accepts Anthropic's Commercial Terms of Service, the customer also accepts the DPA. A person who asks how to sign the DPA is therefore asking about something that accepting the Commercial Terms of Service already accomplishes. Anthropic also makes the DPA available to view.

One exception concerns the route by which Claude is reached. Some people access Claude through a third-party platform or service provider. In those cases their use of Claude is governed by the terms of service of that third-party platform.

The three documents and their relationship can be summarized this way:

| Document | Relationship |
|---|---|
| Commercial Terms of Service | The terms a customer of Anthropic's commercial products accepts |
| Data Processing Addendum (DPA) | Automatically incorporated into the Commercial Terms of Service and accepted along with them |
| Standard Contractual Clauses (SCCs) | Come with the DPA and are incorporated together with it |